In Go, dropping or replacing the Claude API key on one call takes different options under API version `2026-10-21`, because the SDK now sends the key as `Authorization: Bearer <key>`. Deleting `X-Api-Key` leaves the key on the request, and setting `X-Api-Key` with `option.WithHeader` adds a second key alongside the client's. Dropping the key is done with `option.WithHeaderDel("Authorization")`, and replacing it is done with `option.WithAPIKey`.

```go
// No key on this request
client.Messages.New(ctx, params, option.WithHeaderDel("Authorization"))

// A different key on this request
client.Messages.New(ctx, params, option.WithAPIKey(otherKey))
```